OpenTelemetry is how owners on Claude Team and Enterprise plans stream Cowork events to SIEM (security information and event management) and observability tools. The stream gives security teams visibility into tool calls, file access, human approval decisions, and more. It doesn't replace audit logging for compliance purposes. Owners have this option in organizations where Chat and Cowork are separate options.